Five minutes, written `"5m"`, is the default deadline for a dialog that Claude Code forwards to a remote client such as a Remote Control or SDK host. You can shorten it to `"60s"`, extend it to `"10m"`, or switch the deadline off with `"never"`. The string goes in the `dialogExpiry` key (Claude Code v2.1.224 or later), in user or managed settings. To override the saved value for a single session, set the environment variable `CLAUDE_CODE_USER_DIALOG_TIMEOUT_MS`, which wins over the key.

This example turns the deadline off:

```json
{
  "dialogExpiry": "never"
}
```